# Worked Example: Three Bonds and a +100bp Scenario

An analyst holds three bonds and wants a risk and return summary. She uses `/review-fi-portfolio`, a command in the partner-built LSEG Financial Analytics Plugin, which is kept in Anthropic's GitHub repository anthropics/financial-services. The command produces one consolidated fixed income report by pricing the holdings, enriching them with reference data, projecting their cashflows and stress testing them under rate scenarios.

Its argument pattern is `<ISIN1,ISIN2,...> [scenario e.g. +100bp]`, that is, a comma-separated list of identifiers and then, optionally, a scenario. With placeholders standing in for her real identifiers, she types:

```
/review-fi-portfolio ISIN1,ISIN2,ISIN3 +100bp
```

Here "+100bp" means a rise of 100 basis points, or one percentage point, in rates.

The list of identifiers satisfies the only required input. CUSIPs or RICs would have been accepted in place of ISINs. Position sizes and a valuation date are optional. If she gives no sizes or weights when Claude asks, the command assumes equal weight, so each of her three bonds counts for one third. If she names no date, the valuation is as of today. Had she left off "+100bp", the scenario would have defaulted to the standard grid.

Once pricing is done, the command has Claude call `yieldbook_bond_reference` for each of the three bonds. Seven attributes are pulled for every bond: security type, sector, ratings, coupon type, call features, issuer and country. Claude then groups the portfolio four ways, showing her its composition by sector, by rating, by maturity bucket and by currency.